A patent-monitoring service submits long web research jobs to Claude in batches, with Resumable Messages enabled on its requests. Some results come back unfinished, and the developer's handler keeps only the partial content for a retry.

Those results have `stop_reason: "pause_turn"`. In a Claude API batch, server tools such as web search run in an agentic loop on Anthropic's side, and this stop reason appears when the loop reaches its per-turn iteration limit. The turn can be picked up again.

Resumable Messages is in beta, and enabling it on a request affects how the continuation is sent. The paused result is continued in a later batch, and that request carries two things: the paused content and the result's resumption token. The handler therefore needs to save the token next to the content for each paused result and include both when it builds the next batch.